**`message.role` as a guard in Anthropic TypeScript SDK v1**

`message.role` tells TypeScript which member of the `Anthropic.MessageParam` union it is handling. In SDK v1 the system type differs from the user and assistant types, so code that accepts a message of any role has to test `role` before replacing or adding content blocks, and before reading `clear_at` or `output_config`, which in `beta` exist only on the system type.

```typescript
const copy: Anthropic.MessageParam =
  message.role === "system" ? message : { ...message, content: blocks };
```